**If I point my Cowork plugin's `plugin.json` at custom folders, does that switch off the normal discovery of components?**

No. According to Anthropic's create-cowork-plugin skill, custom component paths supplement auto-discovery and do not replace it. The manifest accepts them through four keys, `commands`, `agents`, `hooks` and `mcpServers`:

```json
{
  "commands": "./custom-commands",
  "agents": ["./agents", "./specialized-agents"],
  "hooks": "./config/hooks.json",
  "mcpServers": "./.mcp.json"
}
```

As the example shows, `agents` can take an array of paths, here listing both `./agents` and `./specialized-agents`. The paths you specify in a Claude Cowork plugin are added on top of what auto-discovery finds.